# Counting exercise: how close is this session to the 25-thread limit?

A session in Claude Managed Agents (beta, header `managed-agents-2026-04-01`) may hold at most 25 child threads at a time. A child thread is any session thread other than the primary one. This exercise counts the places in use for a made-up session.

First, print the threads with the Python SDK:

```python
for thread in client.beta.sessions.threads.list(session.id):
    agent = thread.agent
    label = agent.type if agent.type == "advisor" else agent.name
    print(f"[{label}] {thread.status}")
```

The label is the agent's type for advisor threads and the agent's name for the rest. Suppose the session has 30 threads, none of them archived:

| Group | Threads | Counts toward 25? |
| --- | --- | --- |
| Primary thread | 1 | No |
| Copies of the `translator` subagent, `running` | 6 | Yes |
| Copies of the `translator` subagent, `idle` | 12 | Yes, until archived |
| `proofreader` subagent, `idle` | 1 | Yes, until archived |
| Advisor consultation threads | 2 | No, exempt |
| Threads of a workflow run | 8 | No, exempt |

The count is 6 + 12 + 1 = 19, which leaves 6 places.

Two mistakes are easy to make. One is counting agents instead of threads. The primary thread's agent can call many copies of one subagent, so `translator` is one `agent` with 18 threads, and each takes a place. The other is skipping idle threads. They hold their places until you archive them, so archiving the 13 idle threads would bring the count down to 6.